Nothing happens on the sandboxed desktop until the developer's own code makes it happen. Claude may ask for a click or a keystroke, but it doesn't connect to the environment where that action takes place. A program in the middle receives the request, translates it into an action in the computing environment, captures what came out (a screenshot or command output, for example), and hands that result back to Claude. This receive, translate, capture and return sequence is how an application serves the computer use tool, `computer_toolset_20260801`, on the Claude API.